Four rewrites in, the seating-plan instructions behind a wedding planning app's Claude assistant still fail their tests. The vendor-email instructions, by contrast, scored well until the company changed its booking process.

Both are Agent Skills, and the last stage of the Skill lifecycle, iterate or deprecate, treats them differently. A Skill should be deprecated when failures persist across updates, when its evaluations consistently fail, or when its workflow is retired. The seating-plan Skill matches the first two conditions, so it goes. A Skill should be updated when workflows change or evaluation scores decline, which describes the vendor-email Skill. The developer revises it for the new booking process, and the new version is promoted only once the full evaluation suite passes, not just the queries related to the change.